**Q: New to this. I added `cache_control` to my Claude API request and got no error, so is caching working?**

A clean response proves nothing about prompt caching. When a prompt is shorter than the model's minimum cacheable length (512 tokens on Claude Opus 5.6), the Claude API handles it uncached, despite the marker, and raises no error. Inspect the usage fields, as in this Python example:

```python
client = anthropic.Anthropic()

response = client.messages.create(
    model="claude-opus-5-6",
    max_tokens=1024,
    cache_control={"type": "ephemeral"},
    system="You are an AI assistant tasked with analyzing literary works.",
    messages=[{"role": "user", "content": "Analyze the major themes in 'Pride and Prejudice'."}],
)
print(response.usage.model_dump_json())
```

If `cache_creation_input_tokens` (tokens written to the cache) and `cache_read_input_tokens` (tokens retrieved from it) both show 0, nothing was cached, and a too-short prompt is the likely reason.